Guessing a REST path from an SDK name goes wrong for workload identity federation in the Claude Admin API, since the SDK nests what the URLs keep flat. Over HTTP, issuers are at `/v1/organizations/federation_issuers` and rules are at `/v1/organizations/federation_rules`. An API key will not work for creating, listing or archiving either one; an `org:admin` OAuth token sent as a bearer credential is required. Python reaches the pair as `.issuers` and `.rules` on `client.beta.organization.federation`.